### Should I fine-tune Claude on a random sample of our contracts?

*A random draw seems like the unbiased choice to me.*

The fine-tuning process for legal summarization starts somewhere else: with the failures. Begin by collecting cases where Claude's summary was inadequate. Typical examples are a summary that omitted a critical legal detail, one that misunderstood the context, and one that used inappropriate legal terminology. After you have identified those issues, compile the problematic examples into your training dataset. The failures you collected determine what the dataset contains. Keep in mind that fine-tuning, meaning training Claude on your custom dataset, is currently possible only through Amazon Bedrock.